An associate new to privacy work usually starts every analysis with state consumer privacy statutes. He asks why a triage tool wanted to know about health and financial records before mentioning any state law.

The ordering comes from Step 3, the mandatory assessment check, of the use-case-triage skill in the privacy-legal plugin of Anthropic's claude-for-legal repository. The skill tells Claude to ask the activity-based federal overlay question before researching regime-specific triggers. A federal overlay is a sectoral federal regime, such as GLBA, HIPAA, FERPA or COPPA, that governs a particular category of data.

The skill's reasoning is that when processing touches a federally regulated data category, the federal overlay, not state privacy law, is usually the controlling framework, and triage should surface that early rather than as an afterthought. If any overlay applies, Claude is to research and cite the specific provision before continuing.